Suitability and best execution are the advisor's responsibility, so a table of proposed trades drafted by Claude has to read as material for advisor review, not as advice or a recommendation, in every row. The advisor also receives just one such plan. Alternative plans are drafted only on the advisor's request, which the close of the review offers. These instructions come from portfolio-rebalance-review, one of the skills in Anthropic's Claude for Financial Advisors plugin.